**I picked Opus 5.6 in Claude Code and `/fast` says ON, but it doesn't feel any quicker. Is something broken?**

Nothing is broken. Fast mode, Claude Code's higher-priced, lower-latency configuration, isn't generally available for Opus 5.6 on the Anthropic API, and that includes Claude subscription plans. When you select Opus 5.6 yourself with fast mode on, the model runs at standard speed, and the `/fast` toggle keeps showing **ON** regardless. The indicator therefore doesn't prove that your responses are fast on that model.

To get fast responses again, switch to Opus 5.5, which does support fast mode:

```
/model claude-opus-5-5
```